**The `initial_events` array of Create Deployment**

`initial_events` lists the events that are sent to each session immediately after it is created from a deployment. It is a required body parameter of `POST /v1/deployments` in the Claude API's beta Managed Agents, and it holds at least 1 event and at most 50. Every entry has one of three types: `user.message`, `user.define_outcome` or `system.message`.

```json
"initial_events": [
  {
    "type": "user.message",
    "content": [{"type": "text", "text": "Summarize the open tasks."}]
  }
]
```